System prompt instructions are one of two replacements for prefilling on Claude Platform; the other is structured outputs, on models that support it. Prefilling means starting the `Assistant` turn with the desired format. A replacement is needed on Claude 4.6 and later models and on Claude Mythos Preview, none of which support a prefilled turn. Structured outputs is the option meant for JSON that follows a schema.